`metadata` on a Claude Managed Agents (beta) agent holds arbitrary key-value pairs that exist for your own tracking. It is one of three descriptive fields. `description` states what the agent does, and `name` is a human-readable label such as `"Coding Assistant"`. Of the three, only `name` is required. An example agent created without the other two returns `"metadata": {}` and `"description": null`.